The `amount` field of a List Effective Spend Limits row can be `null`. In this Claude API endpoint (`GET /v1/organizations/spend_limits/effective`, Claude Enterprise organizations only), a `null` amount says that no limit applies for the period named in that row's `period` field, and nothing more. Periods resolve independently of one another, so the member may still be capped by a different period.